# Design review: one offering approved as both a Managed Service and a Constrained Offering

The proposal under review comes from a firm in the Anthropic Cyber Defender Program whose Offering Approval lists two offering types. Comments refer to version 1.0 of the Program Requirements, effective November 16, 2026.

**Proposal: follow only the Constrained Offering rules.** Rejected. A customer must meet and maintain each requirement matching the offering type, Program Models and Access Tiers in its Offering Approval, and an offering approved under several types is subject to the rules for each.

**Proposal: begin managed work on a client's verbal go-ahead.** Rejected. Written client authorization for the in-scope systems must be in hand before any engagement, and the End Customer's identity and legitimacy must be verified. The engagement record needs the Approved End Customer, authorized scope and dates, available to Anthropic on request.

**Proposal: let analysts use the Managed Service model access on the firm's own internal security work.** Flagged. Model use for explicit internal security efforts, or outside a registered engagement, is treated as out-of-scope traffic.

**Proposal: attach model transcripts to Managed Service reports.** Rejected. Approved End Customers receive finished artifacts (reports, findings, PRs) and no transcripts, raw model output or direct model access.

**Proposal: pool all customers' data in one unpartitioned retrieval index and cache.** Rejected. Constrained Offerings must logically isolate each customer's Inputs, Outputs, files, artifacts and model context, including session, memory, cache, retrieval index, and tool or agent state, so nothing from one customer reaches an invocation for another or affects its Outputs or deliverables.

**Proposal: keep using the current version after Anthropic issues an update.** Accepted with limits. The prior version continues only during any transition period under Section 9(b) of the Anthropic Cyber Defender Partner Addendum, and the update notice may say otherwise.